**Can I give an agent read-only access to my Merchkit catalog?**

According to Merchkit's listing in the Claude marketplace, you can. Permissions are scoped at the moment you connect the plugin, so an agent that should only inspect the catalog can be granted read-only access. Merchkit states two further properties of the plugin's tools. Every tool is workspace-scoped, and every tool runs the same validation as the Merchkit API. A request made through Claude is therefore checked against the same validation that applies to a request sent to the Merchkit API directly.